# How to choose scopes for managing Zoom Revenue Accelerator teams

This guide follows the granular-scopes reference in the OAuth skill of the Zoom plugin, a Claude plugin in Anthropic's knowledge-work-plugins repository. A granular scope is an OAuth permission string tied to particular API endpoints.

**Step 1: Plan for admin scopes.** The reference lists a single `:admin` scope for every Teams endpoint in Zoom Revenue Accelerator. None has a user-level or `:master` alternative.

**Step 2: Add the read scopes you need.** Reading is split five ways. Get Team Detail takes `zra:read:team:admin`, and List Account Teams takes `zra:read:team_list:admin`. List Team Members needs `zra:read:team_members:admin`, List Team Managers needs `zra:read:team_managers:admin`, and List Unassigned Team Users needs `zra:read:unassigned_team_users:admin`.

**Step 3: Cover changes to the team itself.** Three scopes each serve several endpoints:

- `zra:write:team:admin` applies to Create Team and to granting additional access, whether to the current team or to target teams.
- `zra:update:team:admin` applies to Update Team name and Move team to new parent.
- `zra:delete:team:admin` applies to Delete Team and to removing additional access from the current team or from target teams.

**Step 4: Cover membership.** Assign Team Members is listed with `zra:write:team_members:admin` and Unassign Team Members with `zra:delete:team_members:admin`. Unassign Team Managers is listed with `zra:delete:team_managers:admin`.

**Step 5: Note one spelling.** The reference gives Assign Team Managers as `zra:write:team_manages:admin`. The resource there reads "manages", while the read and delete scopes for managers read "managers".